Claude Code, by Anthropic's account in its April 2026 article on Claude Cowork, put an agent in the command line in 2025. Developers then started handing it some of their most tedious and time-intensive workflows, ranging from parsing data and modernizing legacy systems to shipping features across multi-service codebases. They did so while connected to their most critical business systems.